**Troubleshooting: behavior that changes after upgrading the Anthropic Go SDK from 1.79.0 to a 2.x release**

*Symptom: spans from the SDK show up in your tracing backend, although you wrote no tracing code for it.*
Version 1.81.0 of the Anthropic Go SDK (`anthropic-sdk-go`), released 2026-10-14, added native OpenTelemetry tracing. When an app registers a global tracer provider, the SDK creates spans with that provider, and they are exported alongside the app's other traces. Outgoing requests also receive trace context headers from the global propagator. There are two ways to switch this off. Pass `option.WithoutOpenTelemetry()` to the client, or set an environment variable:

```sh
export ANTHROPIC_OPEN_TELEMETRY=false
```

*Symptom: a stream consumer receives events whose names it does not handle.*
Version 1.83.0 (2026-10-20) made the client yield server-sent events (SSE) with unrecognized event names. Code that branches on the event name should have a default case. If you are rewriting the loop anyway, note that 1.79.0 (2026-10-07) added `All()` iterators to SSE streams and to auto-pagers, the helpers that walk through paginated lists.

*Symptom: code that worked on 1.84.0 needs attention on 2.0.0 or later.*
Release 2.0.0 (2026-10-21) added support for the new API version 2026-10-21, and that addition was marked as a breaking change. Treat the step from 1.x to 2.x as a migration and test it separately from the other upgrades. The same release gave the call that lists spend limits a `workspace_id` filter and the `usage_tier` scope type, so check code that inspects spend limit scope types as well.